For a review of LinkedIn Advertising in Campaign Manager that covers lead generation, targeting and creative together with B2B campaigns, conversion measurement and qualified pipeline, the LinkedIn Ads Optimizer – Automations.app plugin provides a dedicated skill. This plugin is made by Automations.app and listed in the Claude marketplace, and the skill that performs this audit is called `linkedin-ads-audit`.